`client.beta.environments.archive` and `client.beta.environments.delete` both take an environment ID in the Ruby SDK, but they treat a Claude Managed Agents environment differently. Archiving makes the environment read-only, and sessions that already exist on it continue. Deleting has a precondition: it works only if no sessions reference the environment.

```ruby
# Archive an environment (read-only, existing sessions continue)
client.beta.environments.archive(environment.id)

# Delete an environment (only if no sessions reference it)
client.beta.environments.delete(environment.id)
```